A PHP application working with Managed Agents may want an overview of its environments, or it may already hold an ID (of the form `env_...`) and want just that one. An environment is what a session points to with `environmentID` at creation. The single lookup is `$client->beta->environments->retrieve()`, and the overview is `$client->beta->environments->list()`, both beta methods of the Claude PHP SDK.

```php
// One environment, by ID
$one = $client->beta->environments->retrieve($environment->id);

// The list of environments
$all = $client->beta->environments->list();
```